Priya runs a small event-planning team and tracks vendor tasks in Asana. Every morning she asks Claude how the spring conference is going, reads the summary, then switches to another browser tab to tick off what got done. She wants to stop hopping between windows.

An interactive connector in Claude fits this need. Interactive connectors are Claude connectors that display live, working apps, such as analytics dashboards, task boards or design tools, directly inside the conversation instead of returning text-only responses. With the Asana connector connected, Priya can ask about the project's status and Claude can open her Asana board right in the chat. She checks off the catering task, updates the venue task's status, and keeps asking Claude questions in the same place. Interactive connectors are available for all users on Claude, Cowork, Claude Desktop, and Claude for iOS/Android.